**A bitbucket.org token without a needed scope**

On bitbucket.org, a token that is missing a scope can leave Claude unable to see comments while it follows a pull request from a Claude Code session, the ongoing work known as a watch. To recover, go to a terminal and enter `/steward` a second time, keeping the same arguments as before. If a prompt asks for a token, supply a new one. The missing scope is only one possible cause, and retyping `/steward` in a terminal is the step to take whenever Claude Code prints `Watch its comments yourself`.